**Q: I figured the `tools` field on a Claude Managed Agents agent was only for Anthropic's built-in tools, and my own functions would go under `skills`. Correct?**

That's mistaken on both counts. In Claude Managed Agents (beta), `tools` holds all the tools available to the agent, and it combines three kinds: pre-built agent tools, MCP tools, and custom tools. Your own tools go there as custom tools. The `skills` field does a different job: skills supply domain-specific context with progressive disclosure. A third field, `mcp_servers`, lists the MCP servers that provide standardized third-party capabilities. Note the split for MCP, where the servers appear in `mcp_servers` and MCP tools count among the agent's `tools`.